After changing what his travel-planning assistant shows while Claude thinks, a developer wants to know whether the change helped. His dashboard for Claude API calls records a single number, the total response time, and it tells him little.

Streaming and the `display` field on the thinking configuration, which controls what streams while the model thinks, are judged on a different main measure: the time until the user first sees anything. Two more numbers belong next to it. One is time to first text, when the answer itself begins. The other is time to finish.

All three are needed because a display setting can make the answer itself arrive later. Travelers might see something on screen sooner while the itinerary starts later, and only the side-by-side numbers reveal that. He should also run his eval, the test set that scores answer quality, as he would for any other latency change.